When a Plugin in an organization's plugin marketplace has no installation setting of its own, it takes an organization-wide one: `auto_install`, `available`, `not_available` or `required`. A member's personal plugin marketplace reports null in place of such a setting. In the Anthropic Terraform provider this value is read through the `anthropic_beta_plugin_marketplace` data source, in the attribute `default_installation_preference`.

```hcl
data "anthropic_beta_plugin_marketplace" "org" {
  marketplace_id = "marketplace_..."
}

output "fallback_setting" {
  value = data.anthropic_beta_plugin_marketplace.org.default_installation_preference
}
```